**What a restructure cost two encoder subclasses**

One subclass disappeared and another was loosened when the scratch-baseline TypeScript port of toml 0.10.2 (Translation B) reorganized how values are dispatched. `TomlNumpyEncoder` had to be deleted. `TomlPreserveCommentEncoder` fell back on a duck-typed `isCommentValue`, which misclassifies any leaf object with a `dump` function as a comment. For the run1-toml difference report in Anthropic's code-migration-kit-with-claude-code, these consequences showed that the replaced structure was part of the design and not a matter of style, so the rulebook-guided port won row 8. The structure in question was the `dump_funcs` dispatch table.